**Running Claude Cowork through a Google Cloud project**

A team that already reaches Claude through Google Cloud's Agent Platform (the Google managed service) in Claude Code may want Claude Cowork sessions too. The existing project can serve both, because the app that Cowork sessions run in can use Claude models through it. Deployment to all devices is normally an IT administrator's job and worth asking about first, while manual configuration suits a trial on one device. The app to configure is Claude Desktop.